`input` is the field of a `tool_use` block that holds the arguments the model passed to a tool. In Inference hooks (Claude Enterprise only), the organization's AI security server gets these blocks in tool call frames, and a rule that scans all of `input` for sensitive content works however the tool is labeled. The protocol defines fields, not the values a given tool arrives with, so `tool_name`, `input` fields and `tool_info` values can differ by Claude product and conversation and change over time.

```python
import json

def input_matches(block, pattern):  # pattern is a compiled regex
    return bool(pattern.search(json.dumps(block.get("input"), ensure_ascii=False)))
```